`kane-write-e2e` is the test-writing skill of Kane CLI Agent Tests, a plugin in the Claude marketplace. It is meant to be used only when the user asks to add, write or generate end-to-end, UI or browser tests for approved acceptance criteria. According to its description, the skill writes those tests in whatever the repository already uses, such as idiomatic Playwright or Cypress.